Looking up how to set up Synthflow, the AI voice-agent platform, or what features it has does not require signing in when it is done through Claude. The Synthflow plugin in the Claude plugin marketplace handles this with a connector that lets Claude search for setup and feature information with no sign-in. The listing calls it the docs-search connector.